`structured_outputs` and `image_input` are two distinct capability entries in the Claude Models API. `capabilities.structured_outputs.supported` covers structured outputs, while `capabilities.image_input.supported` covers vision. Each is read separately. Claude Opus 4.8 (`claude-opus-4-8`) has both set to `true`, as this part of its `capabilities` JSON shows:

```json
{
  "image_input": {"supported": true},
  "structured_outputs": {"supported": true}
}
```